**Lab: growing a compaction edit in three stages (Python SDK, Claude Opus 5.6)**

This lab builds up the configuration for threshold compaction, the beta Messages API feature that summarizes older context into a `compaction` block when a request reaches a set number of input tokens.

**Stage 1: the minimum.** Start with `{"type": "compact_20260112"}`. That one field, with exactly that value, is all the edit requires. The omitted settings take their defaults: a `trigger` of 150,000 input tokens, `pause_after_compaction` of `false`, and `instructions` of `null`, meaning the model's own summarization prompt.

**Stage 2: an earlier trigger.** To compact before 150,000 tokens, add a `trigger`. The floor for `value` is 50,000:

```python
edit = {"type": "compact_20260112", "trigger": {"type": "input_tokens", "value": 50000}}
```

**Stage 3: a pause.** To add content after the summary, such as recent messages to preserve or an instruction-oriented message, set `pause_after_compaction` to `True`. The API then stops after the summary, and a second call resumes the work. This listing returns to the default trigger.

```python
client = anthropic.Anthropic()
messages = [{"role": "user", "content": "Help me build a website"}]

response = client.beta.messages.create(
    betas=["compact-2026-01-12"],
    model="claude-opus-5-6",
    max_tokens=16000,
    messages=messages,
    context_management={
        "edits": [{"type": "compact_20260112", "pause_after_compaction": True}]
    },
)

block = next((b for b in response.content if b.type == "compaction"), None)
if block is not None and block.content is not None:
    messages.append({"role": "assistant", "content": response.content})
    response = client.beta.messages.create(
        betas=["compact-2026-01-12"],
        model="claude-opus-5-6",
        max_tokens=16000,
        messages=messages,
        context_management={"edits": [{"type": "compact_20260112"}]},
    )
```

**Exercise.** The listing searches for the block instead of testing `response.stop_reason == "compaction"`. A normal pause does carry that stop reason, with the block as its only content, but a summary blocked by safeguards arrives as `refusal` and would slip past the test. Add the missing branch for a block whose `content` is `None`. No summary exists in that case, so the branch must keep the original messages when it continues.